**After `ant auth login --profile admin`, my plain `ant` commands started using the admin profile. Is that a bug?**

That is how the Anthropic CLI behaves: a login that names a profile also makes it the active profile. A privileged login therefore leaves the privileged profile active until you switch away.

Plan for it by checking first. `ant profile list` marks the active profile with `*`, so note that name before logging in. When the login is done, reactivate it:

```sh
ant profile list                  # before: note the profile marked *
ant profile activate <profile>    # after the privileged login
```

If the list showed no marked profile, or the marked one was the privileged profile itself, activate another profile from that list instead.